**Version control and Claude API keys**

Version control is a place where a Claude API key should not be kept. Anthropic gives this warning together with its advice on generating a key with the "Create key" button in the Claude Console, such as when replacing a key that may have been compromised. Save the key in a secure location instead; a secrets management system is one example.